**The MCP deployments hit hardest by session removal**

Some MCP deployments cannot adapt to the loss of sessions through a mechanical code change and have to design a replacement instead. The worst affected are gateways that start one upstream for each session. They belong to a small group, 0.7% of a random sample of 1000 open source repos, that used the session ID for proxy or gateway sticky routing. That share was reported in SEP-2567, the Model Context Protocol proposal created 2026-03-11.